Delete Skill has the shorter of the two `DELETE` paths in the Skills API on Claude Platform. The skill ID is its only path parameter, and its target is the skill itself, not one of the skill's versions.

```
DELETE /v1/skills/{id}
```

With the ID `skill_abc123`, the request line reads `DELETE /v1/skills/skill_abc123`. Removing an individual version is the job of a different operation, Delete Version, whose path continues with `/versions/{version}`.